Dana, a Windows endpoint administrator at a game studio, is planning to let programmers run Claude Code Desktop sessions in their Linux distributions. Her draft change ticket says to delete the policy file that marks the PCs as managed, then have everyone relaunch the app.

Neither step is needed. The switch is the registry value `disableWslSessions`, which belongs under the Claude Desktop policy key `HKLM\SOFTWARE\Policies\Claude`. That key is distinct from the similarly named `ClaudeCode` key, where Claude Code's managed settings are stored.

With Claude Desktop v1.19367.0 or later, once the value is `false` under HKLM (the `REG_SZ` string `false`, or the `REG_DWORD` `0`), WSL sessions are allowed even while `C:\Program Files\ClaudeCode\managed-settings.json` is present. Dana leaves the file where it is. She also drops the relaunch step, since Desktop reads the policy every time a WSL session starts.